**Worked Example: Checking Whether Azure MCP Server Fits a Task**

Suppose a developer wants an AI agent to work with Azure services and is looking through the plugins on the Claude marketplace. The developer has four questions, and the listing for Azure MCP Server, found at claude.com/marketplace/plugins/azure-mcp-server, speaks to each of them.

1. **Does the plugin target the right platform?** It does. The plugin's stated job is to provide Model Context Protocol (MCP) integration and tooling for Azure.

2. **Is it meant for agents?** The listing says so directly. It describes the server as creating a connection between AI agents and Azure services, and it calls that connection "seamless."

3. **Which protocol does it follow?** By the listing's account, Azure MCP Server implements the MCP specification. A developer who wants to read about that specification can follow the link that the listing gives, https://modelcontextprotocol.io.

4. **How many servers hold the Azure MCP tools?** One server holds them, according to the listing, which states: "All Azure MCP tools in a single server."

On these four points the developer's need matches what the marketplace listing claims: the platform is Azure, the connection is for AI agents, the protocol is MCP, and the tools come in one server. The next step on the page is the "Add to Claude" link, which opens in a new tab.